Claude Opus 5.6 has its own path around the Claude API's data-retention-required error. An organization that wants to keep zero data retention can check whether it is able to become eligible under Legacy ZDR (legacy zero data retention) for this model, as an alternative to calling it from a workspace with 30-day retention enabled. Eligibility is something to verify and is not a given. The other ways to keep zero data retention are Enterprise Frontier Safeguards, for qualifying organizations, and a model without the requirement, such as Claude Opus 5.5.